**Disk growth and readable transcripts on a long-lived runner disk**

On a Claude Code self-hosted runner whose disk survives the runner process, used space grows over time, and a later session can read an earlier one's transcript copy, uploads and session directory. Reading is possible because all sessions run as the runner's own user. Growth happens because, by default, nothing removes these entries at session end. A persistent `--base-dir` has this effect, as does any setup that restarts the runner on the same filesystem, the Docker Compose recipe included. Plan volume size accordingly. The entries live under `<base-dir>/_sessions/`. Self-hosted environments are in public beta on Team and Enterprise plans.